**Troubleshooting PDF requests to the Claude Messages API**

**The request fails with `organization_media_urls_disabled`.**
PDFs by URL have been turned off for the organization, a setting that an organization admin controls in the Claude Console. Any request whose `document` content block points to a PDF by URL is rejected while it is off. Switch the block's source to base64 data, or upload the file with the Files API and use the `file_id`.

**The PDF is password-protected or encrypted.**
Such files fall outside the format requirement. Claude accepts standard PDFs that have no password and no encryption, so supply a copy without either.

**The request is over a limit even though the PDF alone seems to fit.**
Two ceilings apply. Request size tops out at 128 MB on the first-party Claude API, with different values on other platforms. Page count tops out at 600 per request, dropping to 100 when the request's context window is smaller than 1M tokens. Each ceiling is measured against the whole payload, so everything sent next to the PDF counts too.

**The document is under the page limit but still fails.**
Staying below the page cap does not guarantee success. Many pages of small type, complicated tables, or heavy graphics can use up the context window first. Large PDFs can also fail early, and uploading them through the Files API does not rule this out. Try breaking the document into sections. For a big file, downsampling its embedded images can help as well, since every page is handled as an image.